The migration plan at a food-delivery company books a 2 a.m. maintenance window, during which menu translation, courier chat and review summaries would all jump from the direct Anthropic account to AWS at once. The window is unnecessary. A Claude Platform on AWS organization (the Claude API operated by Anthropic and billed through AWS Marketplace) is independent of the company's existing organization, and both can serve traffic in parallel. The team could move review summaries first, menu translation later and courier chat last, on its own schedule, until everything runs on the new organization.

One check belongs ahead of any production shift: rate limits. A new organization is placed on the Start tier, so the team should compare those limits with its dinner-rush volume. If it needs more, it requests higher limits in the Claude Console.